**Q: What tools does the Taskaid connector expose to Claude? Exact names, please.**

The connector for Taskaid, a personal workspace for task management and day planning, provides eight tools:

```
save_comment
save_list
save_plan
save_task
search_tasks
view_lists
view_plan
view_task
```

Four names begin with `save_`, one each for comments, lists, plans and tasks. Three begin with `view_`: `view_lists`, `view_plan` and `view_task`. The remaining tool is `search_tasks`. Note the plurals, since `search_tasks` and `view_lists` end in an "s" while the other six names are singular. None of the eight Taskaid tools deletes anything, though a save can replace a note or a day's plan.